Observing preserved-thinking failures and enforcing them are separate steps on the Claude API. Adding the beta header `thinking-binding-controls-2026-08-01` gives observation only: blocks whose earlier conversation was edited can be listed, but the header does not turn enforcement on. A developer who wants to know what the application actually pays under enforcement needs the opt-in, which is made request by request. It consists of keeping that header and also setting `thinking.block_binding.prefix_mismatch_behavior` in the request body.